On Monday mornings the front desk of a veterinary clinic group is swamped, and the manager, Elena, only learns how many callers gave up after the fact. She wants a screen that shows what is happening on the lines as it happens.

For this, the Zoom Phone scenarios in the partner-built Zoom plugin for Claude describe a real-time supervisor dashboard. The dashboard draws on `phone.*` webhooks, which are notifications Zoom sends to an application, together with call events. From those it tracks four things: active calls, misses, rejects, and queue pressure. Those map onto Elena's questions of how many calls are live, how many went unanswered, how many were declined, and how backed up the queues are. The plugin sits in Anthropic's knowledge-work-plugins repository on GitHub.